Activity Feed events in Claude Tag include those that a Bundle change records. Bundles are named sets of access, such as connectors, repositories, plugins, credentials, and domains, that are attached to Slack channels or workspaces so that Claude can work with a team's tools. The Claude Tag API, which can change Bundles, is in beta and is available to Claude Enterprise organizations only.